A monthly report that attributes Claude costs to individual users or service accounts needs data grouped by who made each request. That dimension, plus others including API key, workspace and model, became available for filtering and grouping on October 29, 2026, for both Claude Enterprise and Claude Console organizations. Cost came from `/v1/organizations/analytics/cost` and tokens from `/v1/organizations/analytics/usage`. Together they formed the Usage and Cost Analytics API, a beta requiring the `analytics-usage-cost-2026-08-24` header.